Each edit to a Terraform-managed Claude Managed Agents agent results in a new server-side version, whether the edit touches the tools, the system prompt or something else. For pinning, read the exported `version` attribute. The pieces being versioned are set with arguments such as `name`, `description`, `system`, `tools` and `model`, which holds the model ID:

```hcl
model = {
  id = "claude-opus-5-6"
}
```

All of these belong to `anthropic_beta_agent`, the agent resource in the beta Anthropic Terraform provider.